**How path IDs become span attributes in the Anthropic SDK**

A request to `GET /v1/sessions/{session_id}/threads/{thread_id}` has two IDs in its path, and the Anthropic SDK puts both on the request's OpenTelemetry span as strings: the session under `anthropic.session.id` and the thread under `anthropic.session.thread.id`. The plural path segments turn singular in the attribute names. A method that creates an object adds that new object's ID in the same way. All SDK request spans follow this rule, written generically as `anthropic.<resource>.id`.